The sequence user, system, assistant is valid in a Claude API `messages` array, and so is user, system with nothing following. The sequence user, system, user is not, because an operator instruction must close the array or lead into an `assistant` turn. Putting one after an ordinary `assistant` reply also breaks the rules, unless that `assistant` message ends in server-tool use. These are the ordering requirements of the mid-conversation `role: "system"` message, which is offered on supporting models and platforms and is unavailable on Claude Sonnet 5.